**I never named my Java tool. What is it called?**

*With `BetaRunnableTool` in the Claude Java SDK I supplied a class and a lambda, but no name or schema. Did I skip a step? And do I need to switch on strict mode myself?*

You skipped nothing. In the Java tool runner (beta), which automates the loop of tool calls and results, the SDK derives three things from the input class: the JSON schema, the tool name and the input parsing. The name is the class name in snake case, so the class below yields `calculate_sum`. Strict tool use is also handled, since the SDK marks the tool with `strict: true`.

```java
@JsonClassDescription("Add two numbers together")
static class CalculateSum {
    @JsonPropertyDescription("First number")
    public double a;

    @JsonPropertyDescription("Second number")
    public double b;
}
```